**Pending async tool calls: a limit of the Claude API**

A pending async tool call is one that is still running while Claude continues with other work. During that time, a different tool may return text that resembles the pending call's result, and Claude sometimes accepts it as the real one. The Claude API has no way to prevent this. Developers who use async tools need to plan for it in their applications, on the assumption that a look-alike result will sometimes be believed.